Three situations call for a staff member to look over what Claude or any AI has produced: before it goes to someone outside the organization, before publication, and before it informs a decision about a person. Claude Academy's guidance for nonprofits treats this requirement as a constant, to be kept in each version of the AI use policy as the document changes. Among the tutorial's six policy decisions it appears under the heading "A person checks the output."